The Zoom plugin's Meeting SDK iOS 5-Minute Preflight Runbook, a partner-built checklist for Claude, gives advice on which user interface to build first. It says to choose the default/full UI at the start and to move to a custom UI after join/start is stable, meaning that joining or starting a meeting works reliably. The advice appears in the runbook's first check, which covers the integration surface.